**Check the host before pasting a copied request**

Copying a documented request and running it unchanged can hand your credentials to the wrong destination. If the example targets `https://api.anthropic.com` while your terminal holds a single sign-on token or the API key of a self-hosted Claude Managed Agents server, that secret goes to Anthropic. Change the host so that the URL starts with `$ANTHROPIC_BASE_URL`, as in `$ANTHROPIC_BASE_URL/v1/agents/{agent_id}/unpause`.